The `generated-files` endpoints of Anthropic's Compliance API cover files that the assistant created via tool use. Get Claude-generated file metadata returns metadata for such a file, and Download a Claude-generated file downloads its binary content. Both are GET requests that identify the file by `claude_gen_file_id`, shown here in that order:

```http
GET /v1/compliance/apps/chats/generated-files/{claude_gen_file_id}
GET /v1/compliance/apps/chats/generated-files/{claude_gen_file_id}/content
```